**`is_private` in Compliance API project details**

`is_private` is a boolean returned by the Claude Compliance API's "Get project details" endpoint, `GET /v1/compliance/apps/projects/{project_id}`. When it is false, the project is visible to all members of the organization. When it is true, the project is accessible only to its creator and specified collaborators. For a project whose `is_coordinated` flag is true, meaning that its conversations are remote sessions, `is_private` is always true.